To choose a model for a genealogy site's family-history summaries, a developer runs the same Java request against Claude Opus 5, Claude Opus 5.5 and Claude Sonnet 5.6, changing only the model name. The request says nothing about how hard the model should work, so the developer takes the comparison to be even.

The settings are not equal. On the Claude API, effort has a default that depends on the model. Claude Opus 5 defaults to `high`. Claude Opus 5.6, Claude Sonnet 5.6 and Claude Opus 5.5 default to `medium`, and on those three models effort is the control for thinking depth. In this test, Claude Opus 5 ran at a higher level than the other two.

Setting the level explicitly in the Java SDK puts every model on the same value:

```java
.outputConfig(OutputConfig.builder()
    .effort(OutputConfig.Effort.MEDIUM)
    .build())
```

`OutputConfig` is imported from `com.anthropic.models.messages`.